Any agent that used `computer_20251124` for computer use on Claude Fable 5.1 needs a new tool declaration before its model ID changes to `claude-fable-5-2`, unless it runs on Amazon Bedrock. Outside Bedrock, Claude Fable 5.2 no longer accepts that earlier tool and answers with a 400 error. The fix during migration is to stop declaring the old tool and declare the computer use toolset instead, whose identifier is `computer_toolset_20260801`. An agent served through Amazon Bedrock is exempt from this switch.